Porting a "list every session" routine between Claude SDK languages changes the syntax but not the behavior, which is a forward-only walk through the beta Sessions API. Ruby uses `client.beta.sessions.list.auto_paging_each`, while PHP uses `$client->beta->sessions->list()->pagingEachItem()`. In C# the awaited list result is paginated with `(await client.Beta.Sessions.List()).Paginate()`, and Java chains `client.beta().sessions().list().autoPager()`. TypeScript relies on an async loop:

```typescript
for await (const session of client.beta.sessions.list()) {
  console.log(session);
}
```

All five are versions of the SDK's auto-paginating iterator, and none can go backward.